**Windows Bash fixes reaching Team, Enterprise and API keys**

Windows users on Team, Enterprise or API keys received three Bash fixes one version after they first appeared. Claude Code 2.1.335 introduced the fixes for long commands, path hints and the working folder, and Claude Code 2.1.336 made them apply to these users too. Anyone who does not want the command split can switch it off with `disableWindowsBashCommandSplit`.